The `content` field of `app.sendMessage`, the method that an MCP App uses to message Claude, should hold `text` blocks that aren't blank. Claude refuses a blank message. It can also refuse a message that includes a block of any kind other than `text`. This TypeScript call, made on a connected `App` from the MCP Apps SDK, has acceptable content:

```ts
await app.sendMessage({
  role: "user",
  content: [{ type: "text", text: "Plan three dinners from milk, eggs, rice, and spinach." }]
});
```